A game studio's moderation tooling began as single Claude API calls, and its check for declined requests was written for that case. Since then the team has added batches for old chat logs and a triage agent on Managed Agents. Nobody has confirmed that the original check still catches a decline in the newer paths.

A refusal on Claude Platform also appears in batches, threads, compaction and Managed Agents. Anthropic's Refusal responses reference describes how it shows in each of the four, along with the fields of a refusal and when it arrives. The team should read the parts on batches and Managed Agents, compare them with what the existing check reads, and adjust detection for each path. If empty responses or repeated refusals remain afterward, the Refusals and fallback troubleshooting guide covers fixes for both.